**Finding tool contracts and payloads in the commerce-agents shopping agent**

A developer looking for what the shopping agent's read tools return in Anthropic's anthropics/commerce-agents repository will find those payloads in `serialization.py`. The payload schemas for the built-in presentation tools are kept separately, in `tools/presentation.py`. As for the tool contracts themselves, they are listed in a fixed order, and the module that holds them is `tools/registry.py`. Each file is part of the `shopping_agent` package.